**Server paths in `claude_desktop_config.json`**

The server path given in `claude_desktop_config.json`, where Claude for Desktop's Model Context Protocol (MCP) servers are configured, must be absolute. Running `pwd` on macOS or Linux, or `cd` in Windows Command Prompt, supplies it. Windows adds one rule: inside the JSON, separate folders with double backslashes (`\\`) or with forward slashes (`/`). A Windows `args` value with double backslashes looks like this:

```json
"args": [
  "C:\\ABSOLUTE\\PATH\\TO\\PARENT\\FOLDER\\weather\\build\\index.js"
]
```